`convert.py` in Anthropic's openshell-policy quickstart (claude-quickstarts repository) handles every field of OpenShell 0.1.2's endpoint message by name. It refuses any message containing a field that the vendored proto does not define, which is what a newer gateway would send. One case slips through: a field that arrives with a regenerated client is still dropped before the policy is proved. The architecture document therefore says to re-read `convert.py` whenever `third_party/openshell/proto` is updated.